**Whose memory is it when several people use Claude in one Slack channel?**

When five teammates talk to Claude in the same Slack channel, Claude doesn't keep a separate channel memory for each of them. It keeps one set of notes for the channel, and a second channel, public or private, gets a different set. This is how Claude Tag memory works: the unit is the channel, and channel memory has no per-person organization. From a public channel, Claude can additionally save workspace notes, which it reads in every channel of that workspace.